Jonas, a developer-productivity analyst, wants to compare the helper agents that ship with Claude Code against the ones his colleagues wrote, and to separate those that ran in the background from the rest. He needs a measure of effort and a measure of time for each.

Four attributes of Claude Code's OpenTelemetry event `claude_code.subagent_completed`, logged when a subagent finishes and returns its result, give him both the measures and the groupings:

- `total_tool_uses` is the number of tool calls the subagent made across the whole run, excluding `SubagentHandback`.
- `duration_ms` is the run time in milliseconds.
- `is_built_in` says whether the subagent is a built-in agent type.
- `is_async` says whether it ran in the background.

He groups by `is_built_in` and `is_async`, then averages the first two. If he checks the tool count by hand, he leaves `SubagentHandback` out of his tally.